Lena maintains her team's infrastructure repository and has been asked to add Claude to the incident channel. She wants to know which files to bring over.

Anthropic's On-Call Kit (anthropics/oncall-kit) is copied into the repository the on-call channel will read, usually the team or infra repo. Lena merges the whole rules block of the kit's `CLAUDE.md` into her repo's own `CLAUDE.md`, verbatim. She then copies `skills/` (oncall-setup, triage, handoff, and optionally weather), `templates/`, `eval/replay.md`, `ONBOARD.md` and `README.md`. A skill here is a markdown instruction file that tells Claude how to do one job.

The README might look skippable, but the oncall-setup skill reads it by name, so it has to come along. Two directories are optional: `test-fixtures/`, which holds the demo and regression test, and `hooks/`, which is for plugin installs only.